**System requirements for the Python "Build an MCP server" tutorial**

The Python version of the Model Context Protocol (MCP) tutorial "Build an MCP server" (docs version 2026-07-28) has two system requirements. Python 3.11 or higher has to be installed, and the Python MCP SDK must be version 2.4.0 or higher. Beyond the software, the tutorial assumes familiarity with Python and with LLMs like Claude. It builds a weather server with the tools `get_alerts` and `get_forecast`.